**Q: Two things I want to catch in Claude Code telemetry: a hook blocking a result or the end of a turn, and the sandbox stopping a shell command from reaching the network. Possible?**

Both come from the `safety_event` OpenTelemetry event, which applies only to a session on Claude Code v2.1.307 through v2.1.311 that still sends it.

For hook blocks, filter on `category` equal to `"hook_review"`. That shows which result or turn end a hook blocked; read `hook_event`, and `tool_use_id` when a tool call is involved. For network refusals, filter to events where `sandbox_violation_count` is present and isn't `"0"`. Such an event means the sandbox's network proxy refused a connection or request from a Bash or PowerShell command. Read it with `category`, `sandbox_enabled`, and `tool_use_id`.